Reaching PyPI, npm or similar package registries from a Claude Managed Agents container takes an explicit opt-in when the environment's network policy is `limited`, the policy that denies egress by default. The switch for this is `allow_package_managers`. Omitting it leaves the value at `false`, so a developer who wants the registries writes it as `true` in the environment's JSON `networking` block:

```json
{"networking": {"type": "limited", "allow_package_managers": true}}
```